The `quote-build` skill in Anthropic's Claude for Manufacturing plugin makes material lead time the third step of its delivery-date check, and says that it frequently dominates. The skill illustrates the point with steel: "A four-week steel lead time makes a three-week delivery impossible regardless of what the machines are doing." In that example, spare machine capacity would not change the answer.